`scheduled_review.py` is the companion script to the Claude Cookbook notebook "Build a scheduled repository reviewer", which uses the Claude Agent SDK for Python. On a schedule, one invocation of the script performs one review cycle. It runs from its own service directory, accepts the repository to review as its argument, and carries the same output schemas and reply readers as the notebook. The service directory has to be kept outside the reviewed repository. Read the script through once before putting it on a schedule.